`disableBundledSkills` is a Claude Code setting that can turn off skills and also workflows. Claude Code names the setting in the message it shows for a disabled item. For a skill the text is `Skill "<name>" is disabled via disableBundledSkills`, and for a workflow it is `Workflow "<name>" is disabled via disableBundledSkills`. In both, `<name>` stands for the item that was disabled.